The term "Managed Agents webhook" on Claude Platform covers notifications that Anthropic sends to you about session and vault state. It does not cover webhooks that a third party sends to you in order to trigger a session. A GitHub push handler that calls `sessions.create()` belongs to that second group: it is ordinary application code on your side, and no Anthropic-specific wire format applies to the request it receives.